**Saving 10.8 seconds on a paginated sum**

A job that adds up rows spread over many pages can finish sooner when a script does the paging. In a test published on November 2, 2026, Claude Opus 5.5 (medium effort) summed Texas payouts on 2022 losses, served 20 rows at a time, in 36.0 seconds with 816 output tokens through a script it wrote. Calling the tool directly needed 46.8 seconds and 5,262 tokens, and neither answer was wrong. The scripted approach is the Claude API's programmatic tool calling, measured in the Claude Cookbook on latency optimization. Rerunning the test can give different times as service conditions vary.